**`httpx2.Timeout(60.0, read=5.0, write=10.0, connect=2.0)` (Anthropic Python SDK)**

`httpx2.Timeout` is the second type that the `timeout` option of the Anthropic Python SDK accepts, the first being a float. It gives more granular control, with its own values for `read`, `write` and `connect`. The module has to be imported under the name `httpx2`.

```python
import httpx2
from anthropic import Anthropic

client = Anthropic(
    timeout=httpx2.Timeout(60.0, read=5.0, write=10.0, connect=2.0),
)
```